# Worked example: a platform with PHI and non-PHI traffic adopts EFS

A company serves customers through one Claude Platform organization, and part of that traffic includes protected health information (PHI). It wants to offer Enterprise Frontier Safeguards (EFS) while keeping PHI out of EFS.

**Splitting the traffic.** The existing organization keeps the PHI traffic and goes without EFS. Everything free of PHI moves to a second organization, set to **Customer use** and separate from the company's internal organization.

**Getting the organization.** An admin finds that the Verification Portal offers an organization for customer use and creates it there; linking one is also possible. Had the portal offered none, the Anthropic account team would have been the route. Once the terms are accepted, the team sets up EFS and onboards customers in this second organization.

**Onboarding.** An engineer tries the user profile and eligibility list calls from a laptop using CLI sign-in. The production onboarding job authenticates with a Workload Identity Federation token scoped `workspace:developer`.

**Access Transparency.** This is the Compliance API record of access to the company's data by Anthropic personnel. The team creates a new workspace with EFS on, so it is active there before any request, although recording can start up to 2 hours later. Had they enabled EFS in a workspace already carrying traffic, requests sent soon afterward could have stayed uncovered for as long as they were kept. The new workspace avoids that lasting gap. Because Access Transparency isn't on for the whole organization, its other workspaces get no records from this change.